**Changing the 200K-token threshold for compacting idle conversations**

A terminal conversation in Claude Code has to reach 200K tokens before it qualifies for idle compaction, the automatic summary made when a conversation sits unattended and its prompt cache is about to expire. That threshold is adjustable. A user who wants a different minimum size, and who runs version 2.1.290 of Claude Code or a later one, moves it with this variable:

```
CLAUDE_CODE_IDLE_COMPACT_MIN_TOKENS
```